# Questions and Answers About Eve Legal

These answers rest on Anthropic's customer case study of Eve Legal, a Claude-powered platform for plaintiff-side law firms.

**Why does manual casework cost these firms so much?**
Most plaintiff firms take cases on contingency instead of retainer, so they are paid only on settlement and carry every hour of work until then. The case study says this limits the number of cases a firm can accept, and that cases not justifying the hours often go unrepresented.

**Does Eve help before a client has signed?**
Yes. Calls into a firm's call center are transcribed and individually scored, which tells intake teams right away which cases they can help with. Eve's voice agents answer, prioritize, and sign potential clients automatically.

**What happens when a firm starts using Eve?**
A dedicated AI outcomes team guides every new firm through its first 90 days. According to the case study, that process automates 80% of the work the firm used to do manually.

**What results were reported?**
Firms took on up to 30 additional cases per lawyer per year across personal injury, immigration, and labor and employment. They settled up to 60 days faster, their case life cycles ran 50% faster, and settlement values rose by up to 30%. Monthly volume on the platform exceeded 12.5 million documents.

**How do workflows keep running as Eve grows?**
Eve built a custom harness, its own infrastructure around the models, that can reach Claude through Amazon Bedrock, Google Cloud, or the native Claude Platform. It switches among the three routes automatically.